**neimo.: a regulatory research assistant for children's digital safety**

neimo., written in lowercase with a trailing period, is a regulatory research assistant made by k-ID. Its subject is children's digital safety. The Claude marketplace lists it as a plugin, and its listing page carries an "Add to Claude" link for adding it to Claude.

The listing sums up the plugin's purpose in one line: "Answer any kids' privacy or age-assurance question for 200+ markets, with the law cited." That line makes three claims. The topic is kids' privacy and age assurance, the reach is more than 200 markets, and an answer comes with a citation to the law.

A longer description on the same listing breaks the topic into five kinds of question that neimo. answers across those 200+ markets:

- age thresholds
- parental consent
- data protection
- advertising limits
- enforcement

The listing also states where the answers come from. They are described as "grounded in a structured knowledge base maintained by k-ID's legal team rather than generated from model memory." Two origins for an answer are contrasted in that phrase. One is model memory, meaning what a language model recalls by itself. The other is an organized body of regulatory content that k-ID's own legal team maintains. According to the listing, neimo. relies on the second.